**I just set up OpenTelemetry export from the Claude API to our collector and I can't tell if anything is arriving. Does Anthropic's side show whether deliveries are working?**

Yes. Look at `delivery_health.traces` on the `TelemetryDestination` object, which represents the OpenTelemetry destination your organization registered. It reports the most recent results of delivering spans to that destination in three fields.

`last_error` is a message describing the most recent failed delivery, and `last_error_at` is the time of that failure. Both are null until a delivery first fails. `last_success_at` is the time of the most recent successful delivery and is null until a delivery first succeeds. With no failure and no success so far, the object looks like this:

```json
{
  "delivery_health": {
    "traces": {
      "last_error": null,
      "last_error_at": null,
      "last_success_at": null
    }
  }
}
```